**Q: My understanding is that Claude can update our escalation rules in its oncall notes on its own as it learns. Is that correct?**

A: That part is off limits. In the claude-tag-oncall plugin for @Claude Tag, the oncall memory is the shared set of notes every channel reuses, and setup saves it only after a person confirms the setup report. Rules and policy lines (safety rules, alert-investigation exceptions, escalation, severity) change only when a person asks and confirms. What Claude may append itself are dated reference lines: a newly available connector, a recurring alert and its usual cause, a Lesson: line an investigation earned, a Routines entry, a hygiene proposal the team declined, or a playbook entry's hit and miss counts.